A dozen times a day, Mei types nearly the same replies for her gift shop: when the store closes, whether an item can be returned, whether gift wrapping is offered. She keeps a note of paste-ready answers on her phone.

Claude Academy's AI Fluency for Small Businesses course sorts business tasks into three categories by AI-appropriateness, and Mei's replies belong in "AI can handle." That category covers standardized responses, documented information and clear repeatable processes. The course's own example is answering FAQs about hours, return policy or service offerings. Mei's answers are already written down and barely change between customers, so they fit. A complaint arriving in the same inbox would not, because the course places resolving a complaint under "Human should handle."